An infrastructure engineer runs an agent on a third-party provider and never set how tool calls get approved. After one upgrade its sessions started in auto mode, and after a later one they were back to manual approvals.

Both shifts came from the Claude Agent SDK for TypeScript. Version 0.3.286 left an omitted `permissionMode` to Claude Code: a `defaultMode` from settings applied, and on third-party providers or with telemetry off, the session started in auto mode like `claude -p`. Manual approvals then required `permissionMode: 'default'`.

Version 0.3.302 changed this again. An omitted `permissionMode` now starts in `default` mode on third-party providers, with telemetry off or on a fresh install, and keeping auto mode takes an explicit option:

```ts
permissionMode: 'auto'
```

Stating `'auto'` or `'default'` explicitly gives her the mode she intends on either version.